A dedicated account per service is an identity created in each tool specifically for the Claude Tag agent. It brings two benefits. The agent's activity stays separately auditable in that tool's logs, and an admin can revoke the agent's access without touching anyone else's. The account's credential is what the admin adds as the connector for that tool.